**Code execution calls inside Messages Batches API requests**

Code execution tool calls, in which Claude runs Bash commands or edits files in Anthropic's sandboxed container, are not limited to individual Messages API requests. The tool can be included in requests sent through the Messages Batches API as well. Its pricing does not change there: a batched code execution call is priced the same as one made in a regular Messages API request.